Before auditing or sweeping an LLM eval, Claude needs to know where its parts are: the golden set, the function that judges or scores outputs, and the entrypoint that executes a single full pass. When the user has named no particular directory, Claude is told to ask for one. These instructions make up "Locate the eval," the opening step of Anthropic's eval-audit-and-sweep skill in the cwc-workshops repository.